**Q: What order and format do the text and images go in when I send a recorded workflow to Claude for playback?**

In the playback example from Anthropic's article "Best practices for computer and browser use with Claude" (May 13, 2026), the user message content starts with a text block holding the user's prompt. A second text block holds the playback context, which explains the demonstration format. After that, each step that has a screenshot contributes a text label of the form "[Step N: description]" followed by an image block with source type `"base64"` and `media_type` `"image/jpeg"`. Steps without a screenshot add nothing in the loop.

```python
content = [
    {"type": "text", "text": user_prompt},
    {"type": "text", "text": generate_playback_context(workflow.steps)},
]

for i, step in enumerate(workflow.steps):
    if step.screenshot:
        content.append({"type": "text", "text": f"[Step {i+1}: {step.description}]"})
        content.append({
            "type": "image",
            "source": {"type": "base64", "media_type": "image/jpeg", "data": step.screenshot},
        })
```